**Is the fast mode rate for Claude all-inclusive, or can other charges still change it?**

Treat it as a starting figure. Fast mode (up to 2.5x higher output tokens per second at premium pricing) has its own input and output rates, and two kinds of modifiers apply on top: the prompt caching multipliers and the 1.1x data residency multiplier for US-only inference, selected on the Claude API with `inference_geo: "us"`.

Take Claude Opus 5.6, listed in fast mode at $8 input / $40 output per million tokens. US-only inference turns that into $8.80 / $44. A 5-minute cache write at 1.25x comes to $10 per million tokens with global routing. The multiplier for cache reads differs by model, so use the one for the model you call.